Access changes in the Claude Code Discord plugin apply without restarting its MCP server, unless the server runs in static mode (`DISCORD_ACCESS_MODE=static`), which fixes the config at its boot-time contents. The reason is that every inbound Discord message makes the server re-read its state from disk. The `/discord:access` skill commands write their changes to that same place, a single file containing all of the plugin's access state: `~/.claude/channels/discord/access.json`.